**My manager wants one of those spreadsheet-like summaries where totals are broken out across rows and columns, inside our Blazor app. What's that called in DevExpress, and is there a Claude plugin skill for it?**

What your manager describes is a pivot table, also called a cross-tab. DevExpress offers it as the Blazor Pivot Table (`DxPivotTable`), an interactive pivot grid / cross-tab analysis component for Blazor. The `devexpress-blazor-pivot-table` skill in the DevExpress Blazor Components plugin, found in the Claude marketplace, builds and configures it. Use that skill for pivot-style row and column aggregation such as sum, count and average.